**Q: I ran Claude on Vertex AI with streaming in a Python notebook, and instead of my answer the output opens with objects whose names begin with "Raw". Did I break something?**

Nothing is broken. That output is what this Python SDK code produces, with `client`, `model` and `messages` being your SDK client, model name and conversation list:

```python
stream = client.messages.create(
    model=model,
    max_tokens=1000,
    messages=messages,
    stream=True
)

for event in stream:
    print(event)
```

The loop prints whole events, and they begin with a `RawMessageStartEvent` and then a `RawContentBlockStartEvent`. These match the first two event types of a Claude stream: MessageStart, which signals that a new message is being sent, and ContentBlockStart, which opens a new block of text, tool use, or other content. Your answer follows in the ContentBlockDelta events.